The Claude in Chrome side panel, where you work with Claude next to the page you are viewing, runs as a Claude Cowork session on Max, Ultra, and Team plans. On Pro plans it does so as the rollout reaches each user. Enterprise plans need two things enabled for the organization by an owner or admin: Claude in Chrome and Cowork in the cloud. Until both are on, Enterprise users get the classic side panel, which is the previous experience, and they should contact their admin.